Testing Claude API prompt caching with live requests consumes billed tokens, and a representative request may cause the project's tools to run. Where those tools change state, the test can leave side effects behind, so a scratch environment is the right target for it. Both cautions apply to the cache probe, the send-twice scratch script, which needs approval before it is run.